**Design note: credentials for a Ruby project that calls Claude**

*Context.* The team is building on the Claude API with the `anthropic` gem. Developers run the code on their own machines, and one job has to use a particular key handed to it.

*Decision 1: the default client takes no arguments.*

```ruby
client = Anthropic::Client.new
```

This form picks up whichever credential the environment offers: `ANTHROPIC_API_KEY`, `ANTHROPIC_AUTH_TOKEN`, or a profile from `ant auth login` (the sign-in command of the `ant` CLI). No key gets hardcoded. `Anthropic::Client.new(api_key: "your-api-key")` is reserved for the one job that must inject a specific key.

*Decision 2: unscoped keys name their workspace.* An API key that is not scoped to a single workspace has to say which one it is using, by passing `workspace_id: "wrkspc_..."`. The argument belongs on every `create` call.

*Known limitation.* Developers who rely on `ant auth login` will periodically see 401 errors. The gem, up to at least version 2.22.0, reads the sign-in without ever renewing it, so requests fail after the `expires` time that `ant auth status` reports.

*Agreed response.* Nobody replaces the sign-in with a key over this error, because the sign-in is still valid. The developer runs `ant models list`, which renews it, and falls back to `ant auth login` only when that command fails. A 401 that outlasts these steps calls for checking `XDG_CONFIG_HOME`, in case the gem and `ant` are looking in different folders.